Producers can edit settings live in a film crew's scheduling assistant, and the server rewrites the matching entry in `tools[]` the moment they save. Chats that were already open then fail with a 400 on the next turn.

The live rewrite is the cause. Editing a tool's entry mid-conversation changes the very front of the prompt prefix, which restarts the prompt cache. It also invalidates the thinking blocks from Claude's earlier turns. Sending them back returns a 400 on every account on Claude Opus 5.6, Claude Sonnet 5.6, Claude Fable 5.2 and Claude Mythos 5.2, and possibly on other models that run the check.

Leave `tools[]` as first sent. With beta `inline-tools-2026-09-15` (Claude API, Claude Platform on AWS, Claude Models on Google Cloud (Anthropic managed), Microsoft Foundry), append a `tool_addition` carrying `{"type": "tool_definition", "definition": {...}}`. Without that beta, hold the edit for new conversations.